**Why a model switch was refused with no confirmation prompt**

A model change made through `/config`, sent as a `set_model` request, or attempted in non-interactive mode with `-p` can be turned down without the user ever being asked. This happens when a hook wanted confirmation on a surface that cannot show it, since Claude Code reserves that prompt for `/model` in interactive sessions and counts the request for confirmation as a refusal on all other surfaces. The cause is a PreModelSwitch hook, available in Claude Code from v2.1.251, returning `"ask"` as its `permissionDecision`.